**Q: When Claude Code runs in GitHub Actions and loads its feature flags, does it say which repo it's in or who triggered the workflow?**

From version 2.1.359 it names neither. That Claude Code release, dated January 5, 2027, changed Claude Code in GitHub Actions to load feature flags without naming the repository or the person who started the run. The stated reason was that no flag uses those names.

Feature flags still load in GitHub Actions. What changed is that the repository name and the name of whoever started the run are left out when they do.